**So when recording a policy attestation on a user profile, I can send `list` or `policy`, but not `unspecified`. Correct?**

Correct. `BetaUserProfilePolicyAttestationParams` is the type in the Claude API's beta User Profiles API for a policy attestation to record, along with how the platform established it. It is discriminated by `type` and takes only `list` or `policy`, being the union of `BetaUserProfilePolicyAttestationListMatch` and `BetaUserProfilePolicyAttestationDefinition`. The value `unspecified` belongs to a different type, `BetaUserProfilePolicyAttestation`, which describes an attestation already recorded and allows `list`, `policy` or `unspecified`. The type used for recording is the narrower of the two.